# Why a Claude transcript should only grow

On several Claude models, a thinking block (the reasoning returned with an assistant turn) carries a signature tied to its conversation. A Claude API client that changes earlier history and replays those blocks receives a 400: `Invalid signature in thinking block ... bound to a different conversation`.

Claude Fable 5.2, Claude Mythos 5.2, Claude Opus 5.6 and Claude Sonnet 5.6 behave this way on every account. Claude Fable 5.1, Claude Mythos 5.1, Claude Opus 5.5, Claude Sonnet 5.5 and Claude Haiku 5.5 do so under preserved thinking.

The durable answer is an append-only transcript, in which nothing already sent is rewritten. Work that used to be done by editing moves to four mechanisms:

- mid-conversation `role: "system"` messages or tool-change messages;
- turn-scoped `clear_at` reminders, which stay in the history and are never deleted;
- server-side context editing;
- summary-only compaction.

A conversation that is already broken can be rescued once. One route removes the thinking block named in the error along with every thinking block after it, leaving text and tool calls in place. If the history has `role: "system"` messages, or two consecutive messages with the same role, all thinking blocks must go, including those before the named one. The other route is `prefix_mismatch_behavior: "drop_block"`, which requires thinking to be on and therefore does not work with the `between_tools` mode of Claude Sonnet 5.5.

A related field, `thinking.block_binding`, is part of a beta. Without the header `thinking-binding-controls-2026-08-01` it produces its own 400, `block_binding: Extra inputs are not permitted`. Send the header on platforms that offer the controls beta. On other platforms, remove the field and use strip-and-retry.